**When an Inference hooks server can't take 64 MiB bodies**

No request that Anthropic sends to a Claude Enterprise organization's AI security server goes above 64 MiB, but the default body limit on many servers is much smaller. A server has to accept that full size before an Owner enables **Send file content** for file checks (beta). For a server that stays below it, the required alternative is capping uploads so that their file frames remain under what the server accepts. Prompt frames, which carry conversation transcripts, don't shrink with this cap. The cap is the setting **Largest file size (MB)**.